Lucía's shell script calls Claude Code to summarize build logs. When the API is having trouble, the script hangs through a long series of repeated attempts, and she has been wrapping it in her own kill timer.

The environment variable `CLAUDE_CODE_MAX_RETRIES` handles this directly. It sets how many retry attempts Claude Code makes. The default is 10, and lowering it makes failures surface faster in scripts:

```bash
export CLAUDE_CODE_MAX_RETRIES=2
```

Going upward has a limit, since the value is capped at 15. That cap is lifted on Claude Code v2.1.199 or later when `CLAUDE_CODE_RETRY_WATCHDOG`, the setting for unattended sessions, is set. With the watchdog on, the default for transient errors other than capacity errors becomes 300. Lucía wants quick failures, so she leaves the watchdog unset and picks a small number.